Zero Data Retention, or ZDR, has to be requested for Claude Platform on AWS, and a workload arriving from Amazon Bedrock doesn't receive it by default. The program follows the policy of the first-party Claude API, and the request goes to the organization's Anthropic account representative. An organization with production workloads that depend on data-retention guarantees should verify two things before migrating them: that ZDR is enabled for the organization, and that the arrangement applies to the models those workloads call.